A 403 response listing the required scopes is what an application sends when a token lacks the scopes for an operation. If the scopes are present, the application next asks whether the user can access the resource and is an admin, owner or member, and only then calls the Zoom API, handling any API-level authorization errors. These three stages are steps 2, 3 and 4 of the authorization validation flow in the Authorization Patterns reference of the partner-built Zoom plugin for Claude.